**If I filter out my storefront's order emails, what's left in Gmail is real people writing in, isn't it?**

Not reliably. The Gmail inbox traps guide in Anthropic's Small Business plugin warns that removing the obvious storefront sender is not enough, because machine mail comes in two layers. Layer one is storefront and processor mail: order placed, payment received, payout sent, refund issued. Layer two is what can remain afterward: SaaS onboarding drips, product newsletters, ad-credit promotions, sign-in notifications and one-time password mail. In the one inbox the guide describes, everything left after removing the first layer was still noise of this second kind. It tells mail-reading skills to filter both layers before counting human mail.